The default Claude Code managed settings are the settings that apply, in `rbac_groups` mode, to organization members who are in none of the RBAC Groups listed in `rbac_group_order`. They are part of the Claude Code Managed Settings API, a beta limited to Claude Enterprise organizations, and the Claude API returns them from `GET /v1/organizations/claude_code/managed_settings/rbac_group_default`.